Kindora Funder Discovery, a funder research plugin on the Claude marketplace, offers three kinds of work according to its listing. Users can search more than 168,000 foundations, a figure the listing writes as "168,000+". They can also analyze giving patterns and explore millions of grant records. The listing says all three activities happen directly from Claude.